Each morning at nine, Grace opens Claude Code and types nearly the same request: look over yesterday's changes to the clinic booking app and flag problems. On busy days she forgets.

Claude Code scheduled tasks are meant for recurring automation like daily reviews. The trigger is a schedule, so the work starts without Grace opening a session or an outside event arriving. Setup consists of picking a frequency, and she would choose daily.

Scheduled tasks can run in three places: the CLI, Desktop, or the cloud. Other ways of working away from the terminal use different triggers. Remote Control is driven by a person from claude.ai/code or the Claude mobile app, and Channels react to events pushed from a chat app or your own server.